Code that continues stopped Claude turns has to handle a missing token. Absence is certain for compaction requests, and equally certain when the follow-up request could not fit within the context window or the request size limit. It is possible, though not guaranteed, when the response is short. These cases are not exhaustive, since other conditions can also withhold the resumption token in Resumable Messages, a beta feature of the Claude API.